In a sailing passage planner, every reply from Claude goes through a helper that extracts the readable words, and the result is both shown to the skipper and pushed into the history. The team is about to switch on server-side summarizing for voyage-long chats.

That helper would discard something required. With compaction, the Claude API's beta feature for summarizing earlier context on Fable / Mythos 5/5.1/5.2, Opus 4.6+ and Sonnet 4.6+, the API returns a `compaction` block, and the client must send it back on later requests. A history built from text alone loses the block. In TypeScript, the fix separates what is stored from what is displayed:

```typescript
// Loses the compaction block:
// messages.push({ role: "assistant", content: replyText });

// Keeps it:
messages.push({ role: "assistant", content: response.content });
```

`response` comes from `client.beta.messages.create` with `betas: ["compact-2026-01-12"]`. The extracted text still serves for the skipper's screen.